Choosing a personalization feature in Claude starts with what you want to change. A change that should affect every interaction on your account calls for profile instructions, which are set as Instructions for Claude. Guidance or context needed for just one project calls for project instructions. A change to the way responses are formatted and delivered calls for skills.